**If I list the credentials on a Claude Tag bundle in Python, I get a plain list back, don't I? And do domains and targets behave the same way?**

The result is a cursor-paginated object, typed `SyncPageCursor`, and not a plain Python list. All three beta resources under `client.beta.organization.claude_tag.bundles` in the Anthropic Python SDK follow the same pattern: `list(bundle_id, **params)` sends GET to the collection path, such as /v1/organizations/claude_tag/bundles/{bundle_id}/credentials. Only the item type changes:

- `credentials.list` returns `SyncPageCursor[BetaClaudeTagBundleCredential]`.
- `domains.list` returns `SyncPageCursor[BetaClaudeTagBundleDomain]`.
- `targets.list` returns `SyncPageCursor[BetaClaudeTagBundleTarget]`.

```python
page = client.beta.organization.claude_tag.bundles.credentials.list(bundle_id)
```